A record of the finished work closes the guided workflow: it states what was built, which key decisions were made, which files were modified and what next steps are suggested. Before writing it, Claude is instructed to mark every todo as complete. This closing step is Phase 7, named Summary, of the `/feature-dev` command that the Feature Development Plugin provides in the GitHub repository anthropics/claude-plugins-official.